**Tool Reference: The Archera Connector for Claude**

Archera's connector lets Claude work with a company's cloud commitments (Reserved Instances, Savings Plans and Committed Use Discounts) on AWS, Azure and Google Cloud. Its Claude marketplace listing names 24 tools, which are grouped here by name.

**Commitment plans (12 tools).** With the connector, users can build, compare, edit and apply plans of the Recommended, Balanced, High Savings and Agent-Built types, and they can model renewals and exchanges. The plan tools are these:

```
apply_commitment_plan
copy_commitment_plan
commitment_plan_comparison
commitment_plan_covered_resources
commitment_plan_covered_resources_attributes
commitment_plan_covered_resources_summary
commitment_plan_details
commitment_plan_line_items
commitment_plan_recommended
commitment_plan_renewal_commitments
commitment_plan_template_details
commitment_plans_default
```

**Commitments (7 tools).** These names refer to commitments without the word "plan":

```
commitments
commitments_metrics
commitments_summary
commitment_attributes
commitment_comparison
commitment_details
commitment_types
```

**SKU catalog (3 tools).** Each of these names starts with `catalog_sku_`:

```
catalog_sku_attributes
catalog_sku_details
catalog_sku_offer_comparison
```

**Exchanges and cost (2 tools).** The remaining tools are `apply_exchange_recommendations` and `cost_explorer`.

Some names are easy to confuse. Only `commitment_plans_default` uses the plural "plans". Three tools end in `_comparison`: `commitment_comparison`, `commitment_plan_comparison` and `catalog_sku_offer_comparison`. Two begin with `apply_`, one naming a commitment plan and the other naming exchange recommendations.